**Handing an agent its first task as the session opens**

To put an existing Claude Managed Agents agent to work, you need an environment and an opening message. An environment of type `anthropic_cloud` with `unrestricted` networking serves here, and the message is a `user.message` event whose `content` is a list of text blocks. Passing that event in `initial_events` on `sessions.create` delivers the task at creation. The Python code below assumes `anthropic>=0.118.0` and an agent object named `coordinator`; the feature is in beta.

```python
import anthropic

client = anthropic.Anthropic()
betas = ["managed-agents-2026-04-01"]
env = client.beta.environments.create(
    name="curriculum-studio",
    config={"type": "anthropic_cloud", "networking": {"type": "unrestricted"}},
    betas=betas,
)
first = {
    "type": "user.message",
    "content": [{"type": "text", "text": "Plan a 7th grade science unit."}],
}
session = client.beta.sessions.create(
    agent=coordinator.id,
    environment_id=env.id,
    title="Grade 7 unit plan",
    initial_events=[first],
    betas=betas,
)
```